**4000 genes, 400 epochs, 50 latent dimensions**

Selecting 4000 highly variable genes with `sc.pp.highly_variable_genes(adata, n_top_genes=4000, batch_key="batch")`, training with `max_epochs=400` and building the scVI model with `n_latent=50` are all ways to get separate batches to blend in an scvi-tools integration. Before those changes comes a check of how many genes the batches share. Too few shared features is one possible cause, alongside strong biological differences and technical issues. Anthropic's Bio-Research plugin (anthropics/knowledge-work-plugins) files these fixes under the issue "Batches don't mix" in its scvi-tools troubleshooting guide.